**Q: I'm new to this. What does the "default attack surface reduction" stage in the Claude Security plugin actually look for, and what do I get from it?**

Default attack surface reduction is the first of the three stages in the attack surface analysis of the Claude Security plugin for Claude Code. It searches for code that the default configuration reaches but that default functionality never uses. In other words, the code is reachable with default settings even though no default feature calls on it. The stage gives you two things: patch files that close that code off, and a regression suite to test those patches with. The patches come untested, so read each one before you apply it.